**Who actually ships the Anthropic SDK's spans to my monitoring tool?**

*I assumed Anthropic pushes trace data from its side to my observability vendor. Where do I give it the endpoint?*

That isn't how SDK tracing works. The Anthropic SDK emits its OpenTelemetry spans inside your application, and your application's own OpenTelemetry exporter is what sends them to your observability platform. The destination is therefore set in your exporter. A console exporter prints each span so that you can check the output before connecting a platform. When you're ready to send spans to the platform, replace the console exporter with an OTLP exporter that points to it. The SDK produces the spans, and your exporter delivers them.